**Does Claude start from a blank slate when I open a new chat, or is there something already loaded before I type?**

Something is already loaded. Claude comes with a built-in set of standing instructions, meaning instructions that stay in force without your repeating them. That built-in set is called the system prompt, and Anthropic is the author, not you. Because the system prompt forms part of Claude's context, it appears in every chat, and it travels along with each message you send, not only the first one. It isn't hidden from you either: Claude's system prompt is available to read. Any standing instructions you add yourself, such as global instructions, are separate from it.